**`anthropic-version` and `anthropic-beta` on Update Slack Channel**

`anthropic-version` and `anthropic-beta` are the two optional headers of Update Slack Channel, the beta Claude API endpoint that changes a Slack channel's Claude Tag settings. The first is a string. The second is an array of `AnthropicBeta` values. Anthropic's example request for the endpoint sets them as follows:

```
anthropic-version: 2026-10-21
anthropic-beta: experimental-claude-tag-2026-10-21
```